**Anthropic's Subprocessor list**

Anthropic's Subprocessor list documents the cloud service providers that process customer data for Anthropic's commercial products, such as Claude Enterprise and the Anthropic API. Anthropic relies on multiple cloud service providers for this processing rather than a single one, and the list is where they are recorded. Consumer products, meaning Claude Free, Pro and Max, are addressed in a separate Anthropic Privacy Center article.